Querying Slack, then querying Databricks, then joining the answers by hand is how most AI chat tools work, in the view of Zapier AI Automation Engineer Larisa Cavallaro. She reported a single-pass alternative when she asked for operational bottlenecks across Zapier's engineering. The output was an interactive dashboard quantifying inefficiencies, with friction points between functions, efficiency analyses for each team, and "hidden productivity drains we hadn't surfaced on our own." The tool that produced it was Claude Cowork.